**When the self-hosted Agent Proxy reads its secrets file**

The secrets file, the YAML file that maps entry ids to value sources for Claude Code's self-hosted Agent Proxy, is read only when the proxy starts. If the file doesn't parse, the proxy doesn't start. Once running, the proxy answers HTTP 502 to each request that needs a secret value it can't read. The same 502 refusal applies when the value is empty or contains control characters. An edited entry therefore has no effect until the proxy restarts.